`marketplace_id` identifies a plugin marketplace in Claude Enterprise Plugins API requests such as `GET /v1/organizations/plugin_marketplaces/{marketplace_id}`. A valid ID starts with `marketplace_`, as in `marketplace_01VbNcMxZaSdFgHjKlQwErTy`. An ID that lacks this prefix returns `400`. An ID that carries the prefix but does not resolve returns `404`, and so does one that belongs to another organization.